**`/model` and the Effort control in the Claude Code VS Code extension**

`/model`, typed in the prompt box, opens the model picker, where you switch models. Clicking the current model's name at the bottom of the prompt box opens the same picker.

When the model supports it, the picker includes an **Effort** control for selecting an effort level. How long the choice lasts depends on the level: `max` holds for the current session only, while any other level becomes your default for that model.